Before a Python chat app talks to Claude, it needs a Claude API client, and it can write its system prompt down a single time near the start of the file. A few setup lines cover both:

```python
import anthropic

client = anthropic.Anthropic()
SYSTEM_PROMPT = ("You answer questions about returns for a clothing shop. "
                 "Unworn items can be returned within 30 days of delivery.")
```

Here the shop's role for Claude and its 30-day return rule live in the constant `SYSTEM_PROMPT`, while the client comes from importing `anthropic` and calling `anthropic.Anthropic()`.